Thinking blocks from a Claude API response can be sent to another model or another platform. These blocks carry the thinking Claude did before an answer, and they should be sent unchanged. If the receiving model can't read a block, the API drops that block and doesn't bill it. Whether the reasoning is kept depends on which switch is made.